How long is the transcript of an agent session kept? For sessions in Claude Managed Agents (beta), it persists until you delete it, as sessions are stateful resources. In data handling terms, the endpoints `/v1/agents`, `/v1/sessions` and `/v1/environments` are not eligible for zero data retention, abbreviated ZDR. Self-hosted Managed Agents under Legacy ZDR is the one case excepted from that status.